**New requests refused, old agents still running**

After a self-hosted Claude Managed Agents server moves from the Claude API (`anthropic`) to `bedrock`, `vertex`, `foundry`, or `gateway`, region pinning breaks in two different ways. Requests that try to set a region are refused. Existing agents carry on and still show their region, though the server silently disregards it. Confirm before the move that the destination provider runs where your agents are pinned. The field involved is `inference_geo` (`inferenceGeo` in Java and PHP, `InferenceGeo` in C# and Go), which works with `anthropic` only.